**Saw `anonymous_mobile_login_attempted` while paging through compliance activities. What is it?**

This Compliance API activity type records that an anonymous mobile login was attempted. It is one of the types returned by `GET /v1/compliance/activities`, the endpoint that lists compliance activities for the authenticated tenant.

The record has no fields specific to its type. It carries `actor` along with the optional `type`, `id`, `created_at`, `organization_id` and `organization_uuid`. To pull only these records, filter by activity type:

```
GET /v1/compliance/activities?activity_types[]=anonymous_mobile_login_attempted
```